**Sending the full history, and who replays stored conversations, on Claude Sonnet 5.6**

Sending the full history is required when a conversation changes models, and the step applies to every migration to Claude Sonnet 5.6. A second conversation step is narrower. Code coming from Claude Sonnet 5, Claude Sonnet 4.6, Claude Sonnet 4.5, Claude Sonnet 4, or Claude Haiku 4.5 replays stored conversations through the account that produced them. The checklists for Claude Sonnet 5.5 and Claude Haiku 5.5 do not carry that item.